A student who wants to examine the language of the Quran closely might look at its grammar, the root morphology of its words (their formation from roots), the meaning of each word in turn, or a concordance showing where words appear. All four are named, under the heading of deep Quranic language analysis, in the Claude marketplace listing for the plugin called Quran.ai.